**How ignored-marketplace messages changed across Claude Code versions**

The wording for a plugin marketplace that Claude Code registered but wouldn't load depends on the version. In v2.1.286, reasons and fixes were shown in wording that later changed, such as `Its recorded location is network-shaped or unclassifiable (never probed)`. Earlier releases kept the reason in the debug log alone. On those, the shell command `claude plugin list` printed `Marketplace <name> not found`, while a session's `/plugin` **Errors** tab displayed `Marketplace "<name>" is registered but was refused (see the debug log)`.